Only one switch away from a 5.6 model keeps the earlier reasoning: Claude Sonnet 5.6 to Claude Opus 5.6. Any other target cannot read their thinking blocks and answers that request without them. Inbound moves fare better, since reasoning from Claude Haiku 5.5, Claude Sonnet 5.5, Claude Opus 5.5, Claude Opus 5 and older Opus, Sonnet and Haiku models is usable by both, and Claude Fable 5.2 and Claude Mythos 5.2 reasoning by Claude Opus 5.6 alone. The Claude API's model check applies these rules, which are stated but so far unobserved.